**Worked example: a weather tool with the TypeScript tool runner (beta)**

The goal is to let `claude-opus-5-6` answer a weather question by calling a function in your program. The Anthropic TypeScript SDK handles this with `client.beta.messages.toolRunner()`, a method in the beta namespace that runs tools in the Messages API.

First define the tool. Its input can be described with a Zod schema or a JSON Schema, and this example uses Zod through the `betaZodTool` helper from `@anthropic-ai/sdk/helpers/beta/zod`. The helper takes four fields: `name`, `inputSchema`, `description` and `run`, the function that does the work.

```typescript
import { betaZodTool } from "@anthropic-ai/sdk/helpers/beta/zod";
import { z } from "zod";

const anthropic = new Anthropic();

const weatherTool = betaZodTool({
  name: "get_weather",
  inputSchema: z.object({
    location: z.string()
  }),
  description: "Get the current weather in a given location",
  run: (input) => {
    return `The weather in ${input.location} is foggy and 60°F`;
  }
});
```

The client is built with no arguments, since the SDK takes its key from the `ANTHROPIC_API_KEY` environment variable unless told otherwise.

Next, hand the tool to the runner along with the model, token limit and messages:

```typescript
const finalMessage = await anthropic.beta.messages.toolRunner({
  model: "claude-opus-5-6",
  max_tokens: 1000,
  messages: [{ role: "user", content: "What is the weather in San Francisco?" }],
  tools: [weatherTool]
});

console.log(finalMessage.content);
```

The runner does the routing in both directions. It delivers the inputs that the model generates to the right tool and sends the tool's result back to the model. Awaiting the call yields the final message, and the answer is in `finalMessage.content`.